**HTTP 400 and thinking blocks in a tool loop**

A 400 error from the Claude API during a tool loop with thinking can come from how the assistant message was resent with the tool result. Three changes produce it: editing thinking blocks, reordering them, or dropping only some blocks of a run. A fourth change is also risky. Keeping the `thinking` blocks while discarding the `redacted_thinking` blocks leaves the turn incomplete, and that request can return a 400 error as well. Both block types belong in the returned message, in their original order.